**Q: I'm logged in to the Claude Console and stuck on an API connection error. Can I contact support from in here, or do I have to go find another site?**

You can do it from inside the Claude Console. Click your initials in the lower left corner of your Claude Console account, then click "Get help." to contact Anthropic's Support team. The Claude Help Center offers another way in, through the message icon in its bottom right corner, but you don't have to leave the Console. Since a Claude API connection error usually indicates an issue on your end, it's also worth checking whether firewall rules or network restrictions block the Claude API endpoint, allowing the connection in your settings, and confirming that you're not using a VPN for the request.